A game studio's tools programmer already holds an admin key that his scripts use for other chores. Now he wants to pull staff course records from Claude Academy, Anthropic's course site, and he is searching for a way to widen what the old key may do.

He won't find one. Reading enrollments (each is one member's record in one course) through the Admin API takes an Enterprise Admin API key with the `read:academy` scope, and that scope can't be added to a key that already exists. He has to ask the organization's primary owner to create a new key with the scope in claude.ai.

The studio's parent company runs a second organization for a sister studio. The new key won't cover it, because a key reads only the organization in which it was created. Each organization needs its own key, and each must be on Claude Enterprise without HIPAA readiness enabled.